**Worked example: removing spec-ID rules in TRES Finance**

Spec-ID rules in TRES Finance let a user name exactly which acquisition lot is used when an asset is disposed of, overriding the default strategy such as FIFO for that transaction. Suppose an accountant working with the TRES Finance plugin for Claude Code set such rules on outflow sub-transaction `12345` and now wants them gone. The plugin's tres-cost-basis skill lays out the path.

Because deletion is a mutation, and the skill requires the user's confirmation before every mutation, Claude is to ask the accountant first. With approval given, it runs this operation:

```graphql
mutation DeleteSpecIdRules($subTransactionId: ID!) {
  deleteSpecIdRules(subTransactionId: $subTransactionId) {
    success
  }
}
```

```json
{
  "subTransactionId": "12345"
}
```

The argument has type `ID!`, so it is required, and the response holds a `success` field.

The job is not finished there. According to the skill, changes to strategy, reevaluations, spec-ID rules and fiat values take effect only after cost basis has been recalculated, so Claude is told to remind the accountant. Triggering that calculation also needs confirmation.

If the accountant then asks to adjust how the recalculation proceeds, the skill cannot help. The calculation engine (CostBasisCalculator, CostBasisManager) runs server-side. The skill can start it and read its results, but it has no control over the internal flow, caching or S3 queue persistence. A request to set how cost basis moves between two wallets in one internal transfer meets a similar limit, since that carry-over is automatic and cannot be configured per transaction through the API.